**Outcome evaluation is gated on open scripts**

Outcome evaluation in a Claude Managed Agents session with async tools does not proceed while a script is open. It waits for one of two conditions: no script remains open, or a stop ends the turn. A session whose agent has started long-running scripts therefore gets its evaluation later. The async tools setting, chosen when the session is created, doesn't cover an outcome evaluation's own thread.